**Decision guide: what your SDK language changes about streaming refusal fallback**

The client-side refusal fallback middleware (beta) retries Claude API requests that end in `stop_reason: "refusal"`, using a list of entries that each name a fallback model and optional settings. On streaming requests, the SDKs split into two groups. Check your group before you design the list.

| On a stream | Python, Go, PHP | TypeScript, C#, Java, Ruby |
| --- | --- | --- |
| The refusal carries a credit token | Retry | Retry |
| No token, nothing streamed yet | Retry | Your code gets the refusal |
| No token, output already under way | Your code gets the refusal | Your code gets the refusal |
| Entry fields used in the retry | Every field | Only `model` and `speed` |

**Do your entries override more than the model?** An entry that sets `output_config` or `thinking` takes full effect on a stream in Python, Go, and PHP. In TypeScript, C#, Java, and Ruby those fields don't apply to a streamed retry, so plan around `model` and `speed` alone.

**Are you thinking of emptying `betas`?** In Python, TypeScript, C#, Java, and Ruby, an empty `betas` list sends no betas, and refusals then have no credit token. For TypeScript, C#, Java, and Ruby, that means streamed refusals are never retried. Python would still retry those that come before any output. Go and PHP always send `fallback-credit-2026-07-01`.

**Does your code handle a refusal?** It needs to in every language. A tokenless refusal midway through a stream is always returned to you. A refusal is also the result when all fallback requests fail, since each failed one is skipped, with the token passing to the following entry, until the list runs out.